`{"type": "explicit_url", "url": "..."}` is one of three `jwks` settings for a federation issuer, the Workload Identity Federation resource on Claude Platform that registers an OIDC identity provider. It points Anthropic straight at a JWKS endpoint, where the provider's signing keys are fetched. The alternatives suit other providers. `{"type": "discovery"}` applies when the provider serves `/.well-known/openid-configuration` at the issuer URL. `{"type": "inline", "keys": [...]}` uploads the key set itself, for providers that are not reachable from the public internet.